# How to Ask Claude Code Setup for Recommendations

Claude Code Setup is a plugin in Anthropic's GitHub repository anthropics/claude-plugins-official, found under `plugins/claude-code-setup`. Its job is to study your codebase and suggest Claude Code automations that fit it, including hooks, skills and MCP servers.

**1. Decide that you trust the plugin.** The repository's README carries a general warning: make sure you trust a plugin before installing, updating or using it. Anthropic says that it does not control what MCP servers, files or other software are included in plugins, and cannot verify that they will work as intended or won't change.

**2. Make the request in ordinary language.** The plugin is used through natural-language requests. These three are the documented examples:

```
"recommend automations for this project"
"help me set up Claude Code"
"what hooks should I use?"
```

The first two are broad. The third asks about a single kind of automation, hooks, which are automatic actions such as auto-format.

**3. Let Claude scan the code.** Claude uses the plugin's skill to go through the codebase. This step changes nothing in your project, because the skill is read-only: analysis is all it does, and it doesn't modify files.

**4. Read the recommendations.** What comes back is tailored to the codebase that was analyzed. Since the skill makes no file changes, acting on a recommendation is a separate step from receiving it.